**Linked customers**, a section of an OAuth app's **Overview** tab in the Claude Console, lists active connections of every type, but rows for sign-in connections (lasting links made through the signing in with Claude beta) carry no user name. To check one person, a developer with the Admin role opens the app from `https://platform.claude.com/customers/oauth-apps`, takes the user's **Connection ID** from the **User events** tab, and searches for that ID among the rows.